If one prompt in an application labels background material `<context>`, the application's other prompts should use that same name, and the name should describe what the tag holds. Where content naturally forms a hierarchy, the markup should reflect it: a set of reports fits inside one `<documents>` tag, with every report in its own `<document index="n">` tag. Consistent, descriptive names and nested tags are the best practices for XML structuring in prompts to current Claude models (Claude 4.6 and later, plus Claude Haiku 4.5).